**Can I give in-flight MCP calls ten minutes to finish when a tunnel client pod stops?**

Ten minutes is beyond the limit. The Helm value `gateway.drainSeconds` in the Claude Enterprise MCP tunnel stack sets how long a stopping tunnel client gives open calls to end. The default is 60 seconds, and the maximum is 300, which is five minutes:

```yaml
gateway:
  drainSeconds: 300
```

Place `drainSeconds` under the `gateway` key you already have in `values.yaml` instead of adding a second one, because Helm keeps only the last block of a repeated key. Then apply the change.